**Q: What is the Bitrise MCP thing in the Claude marketplace? Is it any use for a Flutter project?**

Bitrise MCP is a plugin listed in the Claude marketplace on claude.com. Its purpose is setting up and managing mobile CI/CD (continuous integration and continuous delivery) on Bitrise, a CI/CD platform for mobile apps. With the plugin, you build, test, and distribute apps from your AI assistant.

Flutter is covered. The Bitrise MCP listing names four kinds of apps: iOS, Android, Flutter, and React Native. A Flutter project is therefore one of the cases that the plugin is described as handling. The listing page offers an "Add to Claude" link.